Turning a visit note or an operative report into procedure codes ready for a claim is the job Anthropic gave one skill in its anthropics/healthcare GitHub repository. A user might ask Claude to "code this op note", "assign HCPCS codes", "code this encounter for procedures", or tell them "what CPT codes apply". For such requests, the skill works on a single encounter and produces the CPT and HCPCS Level II codes a professional coder would submit. Its name is `procedure-coding`, and its folder is `plugins/healthcare/skills/procedure-coding`.